**Support reply: "My Claude Managed Agents session went quiet and I never saw a cost"**

Hello Dana,

Thanks for the logs. Three separate things are going on in your Managed Agents integration.

**Why the session stopped.** Your handler records only that the session went idle. The `session.status_idle` event also includes `stop_reason`, which gives the cause and the type of action needed from the user. A payload looks like this:

```json
{
  "id": "sevt_456",
  "processed_at": "2026-04-07T04:27:43.197Z",
  "stop_reason": {
    "event_ids": ["sevt_123"],
    "type": "requires_action"
  },
  "type": "status_idle"
}
```

With `requires_action`, the session is waiting on you, for example for a `user.tool_confirmation` or a `user.custom_tool_result`. Other events hold similar detail that your handler discards: `model_usage` on `span.model_request_end` and `pre_compaction_tokens` on `agent.thread_context_compacted`.

**Why no cost appeared.** You subscribed to a child thread's stream. `session.usage`, the event with the session's cumulative totals and cost, is never sent on those streams. Open the session stream (`GET /v1/sessions/{id}/events/stream`) or read the session's events list (`GET /v1/sessions/{id}/events`) and it will be there.

**The watchdog script.** You mentioned a job that polls usage and interrupts the session when spending climbs too high. Please replace it with a session budget. The platform's gate runs before each model request, and a session that reaches its cap pauses with `stop_reason: budget_reached` instead of terminating. A reader of the session stream then receives the final cost of that work in `session.usage`, with no extra fetch. To continue such a session, change the budget to a value above the consumed list cost or remove it with `"budget": null`.

Regards,
Sam